PHP logic that sets a property from an enum case and later checks for that same case gets a different answer after the upgrade to Claude API version `2026-10-21`. The check is now false, and no exception points to the cause. In v1 of the Claude API PHP SDK, the object holds the case's value, where previous versions held the case object you supplied. The methods responsible are `with()` and setters such as `withAllowedCallers()`, so review any comparison on a property that was set through them.